**I always assumed changing Claude Code's output style rewrites the system prompt, so I avoid it mid-session. Do I need a restart?**

No restart is needed, and the system prompt stays cached. You can switch output styles during a session with `/output-style`, through `/config`, or with the `outputStyle` setting, and Claude adopts the new style from your next message. Claude Code sends the style's instructions as a message within the conversation. Because prompt caching matches the unchanged start of a request, that request continues to read both the system prompt and the earlier conversation from the cache.